Accountants and lenders are among the people who end up reading a small business's close packet, because the packet gets forwarded to them. For that reason the document must disclose two things, namely the systems it drew on and the ones that could not be used. Anthropic's Small Business plugin sets this requirement in its month-end-prep skill, which guides Claude through closing the month's books.